**How little it takes to enable file editing**

Two strings in a Claude Messages API request are enough to let Claude ask to view and modify files. One identifies the tool version and the other gives the tool's name. With the Anthropic Python SDK and `claude-opus-5-6`, a request for unit tests looks like this:

```python
import anthropic

client = anthropic.Anthropic()

response = client.messages.create(
    model="claude-opus-5-6",
    max_tokens=1024,
    tools=[{"type": "text_editor_20250728", "name": "str_replace_based_edit_tool"}],
    messages=[{"role": "user", "content": "Write unit tests for primes.py."}],
)
```

That two-key dictionary, with `type` and `name`, is a complete definition of the text editor tool.